**Fable is saved as the advisor, but requests go out without it**

A Claude Code settings file can contain the following, and the session can still run with no advisor, the second model that Claude would consult for guidance:

```json
{
  "advisorModel": "fable"
}
```

Attempts to choose Fable by typing `/advisor fable` or through the `/advisor` picker may likewise go unsaved, with the picker directing the user to `/model fable`. These symptoms in the deprecated advisor tool appear on plans that bill Fable to usage credits, when the account requires but has not yet accepted the Fable usage-credits consent.